**Ten tools for SAPUI5/OpenUI5 work, and the plugin that offers them**

Ten tools make up one Claude marketplace listing for SAPUI5/OpenUI5 development, and their names fall into three groups by prefix. Six begin with `get_`: `get_guidelines`, `get_api_reference`, `get_project_info`, `get_version_info`, `get_integration_cards_guidelines` and `get_typescript_conversion_guidelines`. Two begin with `create_`, namely `create_ui5_app` and `create_integration_card`. The remaining pair, `run_ui5_linter` and `run_manifest_validation`, start with `run_`. All ten belong to the plugin called SAPUI5 MCP Server.